`thinking: {type: "adaptive"}` is the Claude API request setting that enables adaptive thinking on Claude Opus 4.8. The feature is opt-in for this model: it takes effect only when the request states it explicitly.

```text
thinking: {type: "adaptive"}
```

A Claude Opus 4.8 request that omits this setting runs with thinking off. Once the setting is present, how often the model decides to think can be steered through prompt guidance.